**Turning down a spend limit increase from Go**

To reject a request for a higher organization spend limit, a program sends POST /v1/organizations/spend_limit_increase_requests/{spend_limit_increase_request_id}/deny. The Anthropic Go SDK represents the reply as a `*anthropic.BetaSpendLimitIncreaseRequest` alongside an `error`. The request ID goes in as a string, followed by a body of type `anthropic.BetaOrganizationSpendLimitIncreaseRequestDenyParams`, and the beta method that accepts them is `client.Beta.Organization.SpendLimits.IncreaseRequests.Deny`.

```go
// body is an anthropic.BetaOrganizationSpendLimitIncreaseRequestDenyParams
denied, err := client.Beta.Organization.SpendLimits.IncreaseRequests.Deny(ctx, requestID, body)
if err != nil {
	return err
}
```